How often to scan and how far ahead to look are set separately. Frequency belongs to an external scheduler such as cron, Temporal, Airflow or EventBridge rather than to the agent, while the look-ahead horizon arrives in the steering event sent to the agent. Weekly / 6 weeks is the default, and a weekly scan covering 4–6 weeks is typical. A single ticket can also be triaged on demand when a PM pings the product counsel with "is this a problem?" This is how timing works in Launch Radar, from Anthropic's anthropics/claude-for-legal repository.